**Q: I assumed going private with PrivateLink means handing every app a new URL for Claude. How painful is that rollout?**

The apps keep their URL. SDK clients and cURL requests to Claude Platform on AWS use the same base URL as before, with the hostname `aws-external-anthropic.{region}.api.aws`. That hostname is the service's private DNS name, and it resolves to your interface endpoint inside the VPC provided private DNS is enabled on that endpoint.

The work is on the network side. Create an interface VPC endpoint in your workspace's AWS region, using the service name format `com.amazonaws.{region}.aws-external-anthropic`. For a workspace in `us-east-2`, that is:

```text
com.amazonaws.us-east-2.aws-external-anthropic
```

Note that the endpoint service name and the hostname are different strings.